**Q: Our Terraform check treats a model as gone once its retirement date has passed. That's safe, isn't it?**

That check is mistaken. In the Anthropic Terraform provider's `anthropic_models` data source, `retires_at` is an RFC 3339 datetime string for the model's currently scheduled retirement, and the schedule can be revised until retirement occurs. When a `deprecated` model shows a `retires_at` date in the past, retirement is overdue. It has not necessarily happened, and the date alone is not evidence that it has.

The retirement signal is the lifecycle stage, which each item exposes as `model_lifecycle`, so test for the value `retired`. Also allow for `retires_at` being `null`, which is the case while a model is `active` or while no retirement is scheduled.